Two colleagues at a regional newspaper, Renee and Kofi, send similar requests from Claude Desktop, which their publisher provides through Google Cloud. Renee's message opens a Cowork session while Kofi's opens a chat, and Kofi wonders whether he pressed the wrong thing.

He did not, because unified Claude gives him nothing to pick beforehand. Unified Claude combines chat and Claude Cowork in one message box, and the device determines what a message starts. On a device that can run Claude Cowork, the message starts a Cowork session, and that session follows the user's Cowork settings. On other devices, the message starts a chat. Renee's computer can run Cowork and Kofi's cannot, which explains the difference. Unified Claude is on by default in current versions of Claude Desktop through Amazon Bedrock, Google Cloud, and Microsoft Foundry.